In Claude Managed Agents, permission policies let you require approval before an agent searches the web or fetches a page. They are relevant once an agent has the two web tools, `web_search` for searching and `web_fetch` for reading pages. On a self-hosted server, where queries and URLs can carry session text to the search service and to the sites read, a policy places approval ahead of those actions.